**Reacting to a failed tool call in Claude Code**

Suppose you want Claude Code to record every broken tool call, notify someone about it, or give Claude a hint on how to recover. Claude Code has a hook event for exactly that moment. It triggers after a tool has begun running and then either throws an error or, for an MCP tool, sends back an error result. Register your handler on `PostToolUseFailure`.